A product designer occasionally fixes small front-end issues, but he finds a black window full of typed commands uncomfortable. He would prefer to hand coding tasks to an AI from an ordinary application on his laptop. Claude Code, Anthropic's tool for bug fixes, tests, and larger coding jobs, can be used that way. Users on the Pro, Max, Ultra, Team, and Enterprise plans can access Claude Code on the Claude desktop app. If his company has him on a Team plan, or if he pays for Pro himself, he qualifies. The desktop app is one of several places to steer and review Claude Code's work, alongside the terminal, an IDE (a code editor with development tools), Slack, and the web.